Test prompts for a new skill are held back until edge cases, input/output formats, example files, success criteria and dependencies have been settled, and Claude is the one to raise those questions without waiting to be asked. To lighten the user's load, Claude looks at the available MCPs and, where research would help (searching docs, finding similar skills, looking up best practices), carries it out in parallel through subagents if it has them, or inline if not. The `skill-creator` skill in Anthropic's anthropics/claude-plugins-official repository calls this step "Interview and Research".